A product manager for a homeowners-association minutes writer wants a funnel chart with three drop-off reasons for boards that start approving payment for their own Claude usage and never finish: "closed the page", "link too old" and "link reused".

That chart can't be built from the app's side. In Claude Platform OAuth linked billing (beta), all three cases end the same way, with no callback to your redirect URI. The person may have closed the approval page, the `request_uri` may have passed its 10-minute lifetime, or it may have been used already, since each works once. Nothing tells your app which happened.

One bucket labeled "no callback" is the accurate metric, and it has one remedy. When the person comes back to the product without a callback, create a new pushed authorization request and send them to approve again.